**A requirement says "API version `2026-10-21`"**

A PHP team handed that requirement meets it by changing the installed library. In the Anthropic PHP SDK, the Claude API version of a request follows from the SDK's major version, so the task becomes finding the release in which `2026-10-21` first appears. That release is 1.0.0, and a project on an older version upgrades to it.